Wen is a lab researcher who avoids the terminal and uses the Code tab of the Claude Desktop app, sometimes on local files and sometimes in an SSH session. She wants to check on a long analysis task from a computer down the hall.

Claude Code's Remote Control works from the Desktop app in both kinds of session. In a local or SSH session in the Code tab, she types `/remote-control` or `/rc` in the prompt box:

```text
/remote-control
```

Once the session connects, she finds it in the session list at claude.ai/code from the other computer's browser. To disconnect, she runs `/remote-control` again. Her own computer has to stay on in the meantime.

The feature is available on Pro, Max, Ultra, Team, and Enterprise plans. On Team or Enterprise, an Owner must first enable the Remote Control toggle in Claude Code admin settings.